Before a team reaches Phase 4 of On-Call Kit setup, @Claude has to be prepared in Slack, and some of that preparation is beyond an ordinary team member's permissions. Someone therefore needs to know which steps are theirs, which belong only to the Owner of the Claude organization, and what request to send that person. Phase 0 of the kit gives a reminder about this. The instructions themselves are in TAG-SETUP.md, the Claude Tag preparation guide in the anthropics/oncall-kit repository on GitHub.